`Anthropic::AWSClient` in the Claude API Ruby SDK has no `middleware:` constructor argument. This matters when upgrading to API version `2026-10-21`, where the client sends its `api_key:` as `Authorization: Bearer <key>`. If a proxy still reads `x-api-key`, define a middleware (a lambda that rewrites outgoing requests) and attach it to every request through `request_options`.

```ruby
send_x_api_key = lambda do |req, nxt|
  next nxt.call(req) unless req.headers["authorization"] == "Bearer #{api_key}"
  nxt.call(req.with(headers: {**req.headers.except("authorization"), "x-api-key" => api_key}))
end
```

Each request then includes:

```ruby
request_options: {middleware: send_x_api_key}
```